Whether an outcome was graded decides where a Claude eval runner writes its cause of failure. A refusal was graded, so its label sits on the result row, inside `grade` or `meta`. A breakdown in the test harness produced nothing to grade, and if it filled that case and repetition's row in `results.jsonl`, a resumed run would treat the work as done and never retry it. Such failures can be logged in a separate errors sidecar instead.